The server gives tools resolved from an MCP (Model Context Protocol) server a composed name of the form `{server}_{name}`, and in a Claude beta Messages API `tool_addition` block such tools are referenced with `mcp_tool_reference` or `mcp_toolset_reference` instead of that name. A plain name matching `^[a-zA-Z0-9_-]{1,128}$` identifies one tool listed in `tools` or, with the `inline-tools-2026-09-15` beta, one introduced by a previous `tool_addition`. The object that carries this plain name, and does not accept the composed one, has `type: "tool_reference"`.

```json
{"type": "tool_reference", "name": "lookup_order"}
```